Greta, an IT manager drafting a wish list for her company's Slack assistant, writes down four requests: give it the company mascot's name, run it through a third-party deployment, set a spending ceiling for each person, and force every working session to end after a fixed time.

None of the four can be done with Claude Tag, Claude working in Slack channels. Controls that aren't available include third-party deployment, renaming the app, per-user spend caps, and session-length enforcement, and the full list is longer.

Greta can plan around what does exist. Claude Tag requires a Team or Enterprise plan, its posts come from the Claude app, and spending is capped with an organization-wide monthly limit and per-channel limits on the Usage page.